Dmitri, a release engineer, told his agent in writing to group changelog entries by component, and it skipped that line entirely. In another test it spent many steps producing a file nobody used. His instinct is to repeat the ignored rule in capital letters.

His instructions are an Agent Skill, and the execution transcripts from its evals are the place to diagnose both problems. A transcript is the full log of what the model did during a run, and it reveals why things went wrong. If the agent ignored an instruction, that instruction may be ambiguous, so Dmitri should reread the grouping line for other possible readings. If the agent spent time on unproductive steps, the instructions behind those steps may need to be simplified or removed.